The Admin API handles most, but not all, of the Amazon S3 setup for customer-owned storage in Enterprise Frontier Safeguards (EFS, beta). Through it you can register your bucket, check it, and attach it, which is useful for a scripted setup or for an organization with many workspaces. The setup file is the exception. It comes from the Claude Console, where an Organization Admin gets it, even when the remaining steps run through the API.